# Levels 5, 6 and 7 of Slash Command Testing

A Claude Code slash command is a Markdown file with optional YAML frontmatter. The command-development skill, part of the plugin-dev plugin in the anthropics/claude-plugins-official repository, includes a reference file, `testing-strategies.md`, that arranges command testing into numbered levels. The last three levels examine how a command behaves when it reaches beyond its own text: into files, into the shell and into other components.

**Level 5, File Reference Testing,** concerns the @ syntax, which a command uses to refer to a file. Four things are checked at this level: that the @ syntax actually loads the file's contents, that a file that does not exist is handled, that large files are handled appropriately, and that several file references work together.

**Level 6, Bash Execution Testing,** concerns the `` !` `` syntax, which runs a shell command from inside the slash command. The tester confirms that such commands execute correctly, that their output is included in the prompt and that failures are handled. The fourth item is a security check: only allowed commands may run.

**Level 7, Integration Testing,** moves from a single command to its surroundings. It asks whether commands work with other plugin components, whether commands interact correctly with one another, whether state management works across invocations, and whether workflow commands execute in sequence.

| Level | Name | Subject |
|---|---|---|
| 5 | File Reference Testing | @ syntax and the files it loads |
| 6 | Bash Execution Testing | `` !` `` commands, their output, failures and permissions |
| 7 | Integration Testing | Other components, other commands, state and sequence |